Before Java code can create a Claude Managed Agents agent, environment or session (all beta resources), it needs a client object from the Anthropic Java SDK. The default way to get one takes a single import and a single line, with no key written into the call. That line invokes the static factory `fromEnv()` on `AnthropicOkHttpClient`, whose fully qualified name is `com.anthropic.client.okhttp.AnthropicOkHttpClient`.

```java
import com.anthropic.client.okhttp.AnthropicOkHttpClient;

var client = AnthropicOkHttpClient.fromEnv();
```